**Worked example: how Claude recalls a Tuesday preference on Thursday**

On Tuesday, a user tells Claude, "I prefer short answers in bullet points." Claude writes that down as a note. On Thursday the user opens a fresh conversation, asks an unrelated question, does not mention formatting, and receives short bullet points.

The mechanism is written memory. Tuesday's full conversation is not present on Thursday. What made it across is the note, which was quietly inserted into context before the user's first message.

**It is not parametric memory.** That term refers to knowledge stored in the model's weights, or parameters, which emerged from learning to predict text during training. Everything Claude knows is either in those weights or in the current context, and the Tuesday preference reaches Claude through the context.

**It arrives ahead of the user's words.** A good deal of material is added to the context before Claude sees the user's first token. This is called prepended context, its exact makeup differs between products, and it can shape what Claude says. The bullet points on Thursday show an inserted note shaping a reply in this way.

**Its location depends on the product.**

- In claude.ai, memory is kept in the settings.
- In Claude Code, Claude reads CLAUDE.md files throughout a codebase.

The process is the same in both places. One instance of Claude records important information, and a later instance reads it back when the next conversation begins. A useful picture is Claude waking up fully refreshed from a nap and looking over the memory files it wrote for itself earlier.